A staging server for a laundromat loyalty app has Workload Identity Federation env vars, plus a profile left on disk by an engineer who once logged in there. The app's TypeScript service authenticates to the Claude API with the leftover profile, while the Anthropic CLI, `ant`, on the same server uses federation.

The SDK version explains the difference. Current Anthropic SDKs follow the same credential order as `ant`, without its platform steps: API key, auth token, named profile, Workload Identity Federation, then the active or default profile. Older releases swap the last two. Python before 2.0, TypeScript before 1.0 and PHP before 1.0 try the active profile before federation, and TypeScript before 1.0 tries a `default` profile before federation too.

Upgrading the TypeScript SDK to 1.0 or later puts federation ahead of the on-disk profile, matching what `ant` does on that server.